A ticketing service for small theaters has arranged for its decrypting office proxy to leave the tunnel client's traffic alone. The developer installing an MCP tunnel in Claude Enterprise wonders whether that exemption means no containers need rebuilding.

The answer turns on the certificate option. With the tunnel client exempted, the TLS-intercepting forward proxy sees only the setup component's requests and its setup token.

- **The install uses a setup token:** add the forward proxy's certificate authority (CA) to `tunnel-gateway`, the image that runs the setup component, and leave `tunnel-client` as published.
- **The install uses your own certificates and no setup token:** build no image, and move on to configuring the forward proxy.

A running install whose CA was created by the setup component follows the first case even after its token is revoked, because a later setup run can fail without the forward proxy's CA.